Who the GC or CLO is, what the escalation matrix looks like and when a matter goes to the business are the topics an in-house team should expect at setup. A midsize or large firm hears different ones: billing thresholds, the approval chain, and the person who signs off above the user. In either setting the standard escalation chain questions in Part 4 of the interview apply. The branching is defined by the `cold-start-interview` skill of ai-governance-legal, Anthropic's AI governance plugin in the claude-for-legal GitHub repository.